# Handover note for the new operator of our self-hosted Claude Managed Agents deployment

You're inheriting a deployment that is behind the current release, so here is what to settle before you book any downtime.

**Who to contact about access.** Self-hosted Claude Managed Agents, which runs on Kubernetes or Docker Compose, is obtained by asking the Anthropic account team.

**Finding out what we run.** Look at the file name of the archive used for the install, because the release number is part of it. If that number is lower than 0.20.0, upgrade. You can jump to 0.20.0 in one move, with no stops at the releases between.

**Taking stock of customizations.** Some setups have extra upgrade steps, grouped in Anthropic's procedure as "Customized deployments". On Kubernetes, these setups are the egress gateway, our own sandbox image, the Files API and a separate database role for migrations. On Docker Compose, they are agent identity and a separate database role for migrations. List which ones apply before you start.

**Reading ahead.** Open `CHANGELOG.md` in the new archive and go through each entry newer than our release. It covers the less common changes, and some security fixes call for replacing keys. Don't follow its upgrade steps, though, because the documented upgrade procedure replaces them.

**Doing the preparation early.** Extract the new release ahead of the maintenance window and give it a copy of our settings. Don't clean up afterward: the old archive, the old images and the old settings are what a rollback needs, so all three stay.